Lena is writing the server code for a music school's online lessons and has reached the point where the token for a video session needs its contents. She has to decide which fields go in and how long the token lasts.

The example token endpoint in the Zoom plugin for Claude, written for the Zoom Video SDK UI Toolkit, builds this JWT payload:

```typescript
const payload = {
  app_key: process.env.ZOOM_VIDEO_SDK_KEY,
  role_type: role, // 0 = participant, 1 = host
  tpc: sessionName,
  version: 1,
  iat: Math.floor(Date.now() / 1000),
  exp: Math.floor(Date.now() / 1000) + 7200 // 2 hours
};
```

`app_key` is read from the `ZOOM_VIDEO_SDK_KEY` environment variable. `role_type` carries the person's role, `tpc` holds the session name, and `version` is 1. `iat` is the current time in seconds, and `exp` adds 7200 seconds to the current time, so the example token expires after 2 hours. Lena fills `role` and `sessionName` from the request body.